Dana heads workplace technology at a mid-sized furniture retailer. Her team is small and has no wish to package every app update by hand, and her analysts want to hook Claude Desktop up to tools of their own choosing. She needs a sensible baseline for an ordinary company rollout through the retailer's cloud provider.

The Standard security profile for Claude Desktop on third-party (3P) fits, and it is the one recommended for most enterprise deployments. Telemetry and auto-updates stay on under this profile, so Anthropic can diagnose issues and ship fixes. Users can also extend Claude Desktop with their own connectors, which covers the analysts' request.

Standard is an example set of configuration keys and not a built-in preset. Dana starts from its keys, adjusts them for her environment, and adds the inference-provider keys for her cloud.